# Decision guide: cloud session or local session in Claude Code?

Claude Code can run a task in two places. A cloud session runs on cloud infrastructure and works with code from your GitHub repositories. A local session runs on your own machine, in Claude Desktop, your terminal, or your IDE. Five questions help sort tasks between them.

**Can you describe exactly what needs to be done?** If the requirements are clear and you don't expect to steer Claude partway through, choose a cloud session. You start the work, leave, and come back when it is complete.

**Is it one of several issues from a bug backlog?** Send them to the cloud. You can assign Claude multiple issues and let them run in parallel. Each task proceeds independently, so several fixes advance at once without you monitoring each one.

**Do you expect to redirect Claude based on what you see?** Stay local. When you aren't sure of the right approach, a local session gives immediate feedback, and you can change direction while Claude works instead of waiting for a finished result.

**Does your local repository hold uncommitted changes?** Run Claude Code locally. Everything stays in one place, and you can iterate quickly without committing or pushing work that isn't ready.

**Do you need results quickly, with rapid iteration?** A local session has lower latency than a cloud session. You can watch Claude work in real time and stop or redirect it if something goes wrong early.

| Situation | Better fit |
|---|---|
| Clear requirements, no steering expected | Cloud session |
| Several backlog bugs | Cloud sessions in parallel |
| Frequent course correction | Local session |
| Uncommitted local work | Local session |
| Fast feedback and rapid iteration | Local session |